**Q: CMake stops with "Could not find glib-2.0" on my Zoom Video SDK for Linux project. Fix?**

Install the GLib development package. The Zoom plugin, a partner-built Claude plugin in Anthropic's knowledge-work-plugins repository, lists this message among the CMake errors on its "Common Build Errors" page for the Video SDK on Linux. Its fix is a single `apt` command:

```bash
sudo apt install -y libglib2.0-dev
```

The package name differs from the name in the error. CMake reports `glib-2.0` as missing, while the package to install is `libglib2.0-dev`. The plugin's guide lists no CMake changes for this error, only the install.